A product manager is drawing a timeline of when AI agents became dependable enough to build on, and he wants the view of a company that shipped a product through several model releases.

Anthropic's case study on Lovable, the app-building startup, says that specific Claude releases marked turning points in what its users could build. Alexandre Pesant, Lovable's product lead, named two. Of the earlier one he said: "Claude Sonnet 3.5 was the first model that made agents work." Of the later one: "Claude Opus 4.5 was the next big step change in reliability on long-horizon tasks, unlocking a new class of projects."

The timeline therefore gets two entries, Claude Sonnet 3.5 for working agents and Claude Opus 4.5 for reliability on long-horizon tasks, and both should be marked as Pesant's assessment.